Listeners and delegates in a Zoom Contact Center iOS app should be in place before any actions are taken. The full order begins with initializing the SDK context early, then obtaining the channel service and registering those listeners. Login or authentication comes third, where it is required, and starting or fetching the channel UI, along with handling engagement status transitions, comes last. The Contact Center iOS 5-Minute Preflight Runbook in the partner-built Zoom plugin gives this four-stage lifecycle order.